Two agents at a mapping company need third-party libraries. The first always uses the same set, declared up front in its environment configuration. The second decides mid-task what to install. The developer wants the narrowest network access for each.

In Claude Managed Agents (beta), the two cases get different settings on a cloud environment with `limited` networking. The first agent's libraries are listed in the environment's `packages` setting, and listing packages there requires `allow_package_managers` to be `true`.

For the second agent, whose environment lists no packages, `allow_package_managers` stays `false`. The developer puts only the registry hosts that agent needs in `allowed_hosts`. The distinction is worth keeping because `allow_package_managers` opens all the package manager hosts, including every repository and path on `github.com`, `gitlab.com` and `bitbucket.org`, where anyone can publish and sandbox code can upload files.